**`user_profile_id` as the one addition in `0x02`**

`user_profile_id` holds the ID of the user profile under which the accessed or preserved data was created. In the Access Transparency transparency log (beta, read through the Compliance API), it is the single field that separates the two leaf versions, which are the fixed field sets for a logged event. Version `0x02` allows it as an optional field, and version `0x01` has no optional field at all. A leaf that includes it has 12 keys instead of 11, and the end of its sorted JSON looks like this:

```text
"type":"anthropic_access","user_profile_id":"uprof_01H7Z9W1CEpdPaGUP2rbg1XD","workspace_id":"wrkspc_01PaGUP2rbg1XDh7Z9W1CEpd"}
```